Claude Opus 5.6 holds two roles relative to Claude Opus 4.6: it is the current Opus model, and it is the model that Claude Opus 4.6 users are advised to consider migrating to. Its base prices are lower on both sides of a request. Input costs $4 per million tokens where Claude Opus 4.6 charges $5, and output costs $20 per million tokens where Claude Opus 4.6 charges $25.